**`Nothing was stashed` error in Claude Code**

`Nothing was stashed` is the opening of an error Claude Code prints after you choose the stash option while pulling a cloud session into your terminal, for example with `claude --teleport` or `/teleport`. It means a folder in your checkout now occupies the place of a git-tracked file or link. Claude Code refuses the stash because it could delete the files inside that folder, and your checkout and index stay unchanged.

```text
Error: Nothing was stashed: "f" is now a folder in place of a tracked file or link, and stashing could delete what's in it for good. Commit the change or move the folder somewhere else, then try again.
```